Find out whether the address that your Kubernetes dispatcher uses for the server responds with a redirect before you upgrade self-hosted Claude Managed Agents from 0.16.0 or earlier. The new version of the dispatcher, which manages sandboxes, won't follow one. If the response is a redirect, put the server's final address in `ANTHROPIC_BASE_URL`. Never make that edit while the dispatcher runs, as it can then delete the files of sessions.